`client.beta.sessions.list()` lists sessions in the Claude API's beta Sessions API, and in the Claude Python and TypeScript SDKs it can be iterated directly. The iterator follows the `next_page` cursor automatically, so the loop reaches every session, not just those on the first page.

Python:

```python
for session in client.beta.sessions.list():
    print(session)
```

TypeScript:

```typescript
for await (const session of client.beta.sessions.list()) {
  console.log(session);
}
```